The sorting is finished, and a litigation support coordinator asks whether the list of withheld documents can go to opposing counsel today. The privilege-log-review skill in Anthropic's claude-for-legal litigation-legal plugin puts a gate before that act. The gate covers serving the privilege log on the opposing party and also designating documents withheld or produced under a protective-order designation such as Confidential, Highly Confidential or AEO (attorneys' eyes only).

At that point the skill tells Claude to read `## Who's using this` in `~/.claude/plugins/config/claude-for-legal/litigation-legal/CLAUDE.md` to check the user's role. If the role is Non-lawyer, it asks whether an attorney has reviewed the log. Its rule is: "Do not treat the log as service-ready without an explicit yes." The coordinator's earlier first-pass review, sorting and flagging needed no gate. Service and designation do.